**Q: I assumed Claude Desktop's on-device policy check covers every session, SSH and WSL included. Right?**

No. The on-device check (Claude Desktop 5.1231.0 or later) asks Claude Code on the device whether it applies the managed policy values that Claude Desktop sent for a Claude tab or Code tab session. Two kinds of session have their own check. A session over SSH is covered by policy status on the remote host, and a Code session in WSL is covered by policy status in WSL. The WSL check runs in Claude Desktop 18.19841.0 or later and reports a missing limit to your collector as `desktop_ssh_policy_check_failed` with `backend_kind` set to `wsl`, rather than as the on-device event `desktop_local_policy_check_failed`.